**Running Claude apps gateway without Docker Compose**

If your network already has an ingress that terminates TLS, you don't need Docker Compose to host a self-hosted gateway for Claude Code. Two values in the config file connect the server to that ingress: the `listen` block binds to a loopback or cluster-internal address, and `public_url` holds the origin that the ingress exposes. With those in place, launch Claude apps gateway straight from the `claude` binary, on Claude Code v2.1.195 or later:

```bash
claude gateway --config gateway.yaml
```

Keep the gateway on a private network, since `/login` refuses a gateway on a public address.